Moving an agent from Anthropic's cloud sandboxes to a self-hosted environment in Claude Managed Agents (beta) changes where its finished files end up. The self-hosted worker performs no upload, so look wherever the agent saved them, usually somewhere under the working directory. In the cloud, the session's system prompt directs the agent to copy results into a dedicated folder; self-hosted sessions get neither that instruction nor the folder. The cloud-only path in question is `/mnt/session/outputs`.